**Something doesn't add up for me. MCP's policy promises twelve months of deprecation, yet the older deprecated features got three. Why the shorter period?**

The twelve months had in practice already been served. SEP-2596 (created 2026-04-17), the Model Context Protocol's feature lifecycle and deprecation policy, grandfathered two features: the HTTP+SSE transport and the `includeContext` values `"thisServer"` and `"allServers"`. Both had been publicly deprecated well over twelve months earlier, so a new window would have restarted time the ecosystem already had.

The policy gave them a three-month grace period from the date the SEP reached Final, matching the shortest window that expedited removal permits. The `includeContext` values also have their earliest removal listed as following Sampling's schedule under SEP-2577. The end of the grace period triggers nothing automatically, because removal stays a Core Maintainer decision.